**Java SDK v3: why can't I assign `backend.apiKey()` to a `String` anymore?**

In v3 of Anthropic's Java SDK, `apiKey()` and `authToken()` on `AnthropicBackend` return `Optional<String>`. Under v2 they returned a `String` that was `null` when that kind of credential was missing. Swap null checks for `isPresent()`:

```java
// Before
String apiKey = backend.apiKey();
if (apiKey != null) {}

// After
Optional<String> apiKey = backend.apiKey();
if (apiKey.isPresent()) {}
```

Expect the same fix for other getters that moved from nullable values to `Optional`:

- `BedrockBackend`: `apiKey()` and `awsCredentialsProvider()`
- `McpResourceFile`: `filename()` and `mimeType()`
- `CredentialSource`: `detail()`
- `HttpRequest`: `body()`